**Q:** If I select no administrators, no users and no outside accounts in the AWS KMS wizard, where does anyone's access come from? This is the CMEK key for Claude Platform on AWS.

**A:** All of it comes from the key policy you wrote for the customer-managed encryption key (CMEK). At the **Edit key policy** step, click **Edit** and replace the entire policy with yours. One statement gives your AWS account full admin control:

```json
{
  "Sid": "AccountRootAdmin",
  "Effect": "Allow",
  "Principal": {
    "AWS": "arn:aws:iam::<AWS_ACCOUNT_ID>:root"
  },
  "Action": "kms:*",
  "Resource": "*"
}
```

Two more statements grant the service principal `aws-external-anthropic.amazonaws.com` the access it needs, each limited by an `aws:SourceArn` condition. With those in place, key administrators, key users and **Other AWS accounts** all stay empty.